**Models** in the Enterprise Admin Console must hold at least one full model ID, such as `claude-sonnet-5-5`, when Claude Desktop on 3P connects to Claude Platform on AWS with AWS sign-in or an AWS profile. A connection that uses a helper script doesn't need the entry. Changing the inference provider clears the **Models** settings whichever method you use, so enter again the settings that you still want, and update any permission policy that selects models.